**Q: I hit a real API response that the types in `@anthropic-ai/sdk` can't describe. Should I just fix the types in the repo, or does this get fixed somewhere else?**

The CLAUDE.md in anthropics/anthropic-sdk-typescript says to fix generator-owned behavior in the generator or the spec, meaning the OpenAPI spec that most of the repository is generated from. It sorts such problems into two kinds:

- A spec bug is a real response the generated types can't represent: a missing field, an unknown enum member, or a nullability mismatch.
- A generator bug is broken generated plumbing: request building, retries, SSE decoding, or serialization.

Your case is a spec bug. If a local patch has to land first, say in the PR that the real fix is upstream.